**What exactly counts as a valid entry in a Managed Agents web tool domain list? One of our sites has accented letters in its name.**

For `allowed_domains` and `blocked_domains` on the Claude Managed Agents `web_search` and `web_fetch` tools, every entry must be a registrable domain name, such as `example.co.uk`, or a subdomain of one, such as `docs.example.com`. Write it as a plain hostname. The permitted characters are ASCII letters, digits, hyphens, underscores and dots.

Accented letters are non-ASCII, so your internationalized domain name won't be accepted as typed. Supply its Punycode form, the encoding that uses the `xn--` prefix. One leniency exists: a single `/` at the end is ignored, so `example.com/` is read as `example.com`.